**Questions and answers: typed settings, analytics and recordings in Zoom Phone**

These answers draw on the Zoom Phone endpoint inventory in the partner-built Zoom plugin, part of Anthropic's knowledge-work-plugins repository. Paths are relative to `https://api.zoom.us/v2`, and each operation ID (the name identifying an operation) appears in parentheses.

*What does call handling attach to?*
It attaches to an extension. GET `/phone/extension/{extensionId}/call_handling/settings` (`getCallHandling`) returns that extension's call handling settings.

*How is a single call handling setting changed?*
Append the setting type to the path, giving `/phone/extension/{extensionId}/call_handling/settings/{settingType}`. There, POST adds a setting (`addCallHandling`), PATCH updates one (`updateCallHandling`) and DELETE deletes one (`deleteCallHandling`).

*Do call queues have a similar arrangement?*
They do, for policies. The path `/phone/call_queues/{callQueueId}/policies/{policyType}` also ends in a type placeholder and takes the same three methods. A policy subsetting is added with POST (`addCQPolicySubSetting`), updated with PATCH (`updateCQPolicySubSetting`) and removed with DELETE (`removeCQPolicySubSetting`). The two families differ in their owner, an extension in one case and a call queue in the other, and in the placeholder, `{settingType}` versus `{policyType}`.

*Where are call queue analytics?*
They are listed by GET `/phone/call_queue_analytics`, whose operation ID is written entirely in lowercase as `callqueueanalytics`. The path stands apart from `/phone/call_queues` and contains no queue identifier.

*How are a queue's recordings retrieved?*
Send GET to `/phone/call_queues/{callQueueId}/recordings` (`getCallQueueRecordings`), with the ID of the queue in the path.

*Which scopes do these calls need?*
Scope names are defined per operation and are frequently granular. The plugin's reference advises checking the Zoom API Hub page for each operation before implementation.